Lena builds an inventory agent for a bicycle shop with the TypeScript Claude Agent SDK. Her stock function returns the sentence "12 units of SKU A-100 in stock". She also wants the figures as proper data, and she has been cramming a JSON string onto the end of that sentence.

A custom tool result has a field for this. Setting the optional `structuredContent` field returns a JSON object that holds the result as machine-readable data. It is returned alongside `content`, the required array of result blocks, so she keeps the sentence and adds the object. Her handler, the async function that runs when Claude calls the tool, now ends this way:

```typescript
return {
  content: [{ type: "text", text: "12 units of SKU A-100 in stock" }],
  structuredContent: { sku: "A-100", units: 12 }
};
```

Since `structuredContent` is optional, tools that need only text can leave it out.